# Handover memo: reading session status on call

To the engineer taking over our Claude Managed Agents alerts:

We recently enabled async tools on our sessions. Managed Agents is in beta, and our requests carry the `managed-agents-2026-04-01` header. With async tools, the agent starts scripts, and those scripts make the tool calls. Our monitor needed no new cases, because the feature brings no additional status, stop reason, or event type. The familiar transitions simply happen at different moments. A session can have several threads, and it reports idle only when none of them is `running`.

**A pending approval on a `running` thread is normal.** A call "waits on you" when it needs our answer, such as a confirmation. That call alone does not idle the thread. While the agent responds, a script computes, or the server runs some other call, the status stays `running`. The thread reaches `requires_action` only when no progress is possible without an answer. At that point, `stop_reason.event_ids` names all the calls waiting on us at that moment, so read the whole array.

**`end_turn` has two causes.** Either the agent is waiting with no script open and nothing left to read, or we interrupted it. Check for an interrupt before telling anyone that the work finished.

**A quiet script may have a delayed call.** The server can hold a call back while other calls run or wait on us. It can also do so while the agent responds, lists the thread's scripts, or ends one of them. When our organization's sessions reach a rate limit, the server tries the script's call again later, and the thread does nothing else until that retry.